Four tool names, `choose_option`, `clear_chat`, `open_agent` and `send_message`, make up the Tools list of one plugin in the Claude marketplace. That plugin lets users in a Claude chat check Indian household bills and sends them to recip.to to pay a bill that is due. It is MyBills AI, whose listing carries the title "MyBiils AI".